**The environment object returned by Create Environment**

`BetaEnvironment` is the object that the Claude API's beta Create Environment endpoint (`POST /v1/environments`) returns with HTTP status 200. It represents both cloud and self-hosted environments. Its `type` is always `"environment"`, and its `id` begins with `env_`, as in `env_011CZkZ9X2dpNyB7HsEFoRfW`. The remaining fields are `archived_at`, `config`, `created_at`, `updated_at`, `description`, `metadata` and `name`, plus `scope`, which is optional.